Context that belongs to a project rather than to any single contributor, and that outlasts everyone who built it, is how Anthropic's article on Brendan MacLean's use of Claude Code characterizes the AI context for Skyline. Skyline is the protein analysis software developed at the University of Washington's MacCoss Lab. Its context for Claude is an open source artifact in its own right, stored apart from the code in a repository named pwiz-ai.